**Does the Claude Tag API treat "approved for CMEK" the same as actually using CMEK when I change a Bundle?**

The two cases get different responses. CMEK is a customer-managed encryption key, and the Claude Tag API is a beta for Claude Enterprise organizations only.

* **Uses CMEK:** A request that adds returns `403` `compliance_configuration_restricted`, `400` `cmek_operation_unsupported`, or `400` `cmek_not_ruled_out`. One that only removes can return `403`.
* **Approved for CMEK, or a setup in which Anthropic cannot rule out such a key:** A request that adds returns `400` `cmek_not_ruled_out`, and removals are allowed.

Because `cmek_not_ruled_out` appears in both cases, that code alone doesn't tell you which one describes your organization. The Anthropic account team can say what you can change.